Before launching a greenhouse-monitoring assistant, its developer opens a spreadsheet and starts cataloguing every habit to forbid, one row each, planning to paste all forty rows into the system prompt. The assistant will run on Claude Fable 5.

That catalogue is mostly unnecessary. Instruction following in Claude Fable 5 has improved to the point where a brief instruction steers most behaviors, with no need to name each behavior separately. Two cases show the pattern. For wordiness, one short brevity instruction works as well as a list of every verbose habit. For deciding when to stop and ask during a long-running workflow, a single principle replaces an enumeration of cases:

```text
Pause for the user only when the work genuinely requires them: a destructive or irreversible action, a real scope change, or input that only they can provide. If you hit one of these, ask and end the turn, rather than ending on a promise.
```

The claim covers most behaviors, not all of them, so some spreadsheet rows may still earn a place.